**I thought one request to Claude per user question was enough. Why does the TypeScript MCP chatbot call the API in a loop?**

A reply can ask for tools, and their results go back to Claude in another request. In the Model Context Protocol (MCP) "Build an MCP client" tutorial (TypeScript MCP SDK 2.0.0 or higher), `processQuery(query: string)` pushes the query onto the conversation history, `this.messages`, then calls the Messages API each turn and gathers text blocks into `finalText`:

```typescript
this.messages.push({ role: "user", content: query });
const finalText: string[] = [];

for (let turn = 0; turn <= MAX_TOOL_TURNS; turn++) {
  const response = await this.anthropic.messages.create({
    model: ANTHROPIC_MODEL,
    max_tokens: MAX_TOKENS,
    system: SYSTEM_PROMPT,
    messages: this.messages,
    tools: this.tools,
  });
  // (refusal check omitted)
  for (const block of response.content) {
    if (block.type === "text") finalText.push(block.text);
  }
  // (other stop_reason checks and tool calls omitted)
}
```

`ANTHROPIC_MODEL` is `"claude-haiku-5-5"`, `MAX_TOKENS` is 10000, and `MAX_TOOL_TURNS` is 10.